# Why wage-hour-qa Researches Instead of Recalling

Anthropic's GitHub repository anthropics/claude-for-legal contains an employment-legal plugin, and one of its skills is wage-hour-qa. A skill is a set of written instructions that Claude follows for a particular task. This one handles employment questions about classification, overtime, meal and rest breaks, leave and final pay, and it answers them for one specific state or country, using a controlling rule that has been researched and cited.

The skill starts from the premise that "It depends" is true but unhelpful. Its aim is a jurisdiction-specific answer resting on cited primary sources, with a flag on any question close enough to need human judgment. Rules are not given from memory, and the stated reason is volatility: wage-and-hour thresholds, exemption criteria and final-pay timing change often and differ meaningfully from state to state.

Exemption status shows the problem. According to the skill, several states index their exemption salary thresholds every year, and several set tiers by employer size. To answer "Is this role exempt?", Claude is told to research the federal and state thresholds, confirm the current amounts and any size tiers, and then research the duties test or tests that apply.

The same caution governs citations, each of which must show its origin. Authority pulled from a legal research connector is marked `[Westlaw]`, `[CourtListener]` or with the MCP tool name. A web result carries `[web search — verify]`, a citation recalled from training data carries `[model knowledge — verify]`, and one supplied by the person asking carries `[user provided]`. The skill treats the two `verify` tags as signs of higher fabrication risk, says those citations should be checked first, and forbids stripping or collapsing any tag.